Teams running Claude Code on Amazon Bedrock in an AWS GovCloud region need model IDs that begin with `us-gov.`. Anyone working with another region prefix, or with application inference profiles, also has to change example IDs before using them. In a sample like `us.anthropic.claude-sonnet-4-6`, the part that varies is the leading `us.`, which is called the cross-region inference profile prefix.